**Decision guide: does a workload suit message threads?**

Message threads, announced by Anthropic in public beta on November 2, 2026, lets an agent using the Messages API send only what is new on each turn. Four questions help in judging the fit.

**Does latency matter, and is the session active?** Anthropic describes message threads as best for active sessions where latency matters. Activity counts because a thread expires 5 minutes after its last request. After expiry the client must resend the full conversation to start a new thread, so a session with frequent pauses of that length keeps returning to full-size requests.

**Is it one of the workloads Anthropic names?** Its list includes three:

- Long-running coding agents, whose conversation grows with each tool result or file edit.
- Computer use agents, whose screenshots stay with the thread and are not re-uploaded on every turn.
- Workflows heavy in documents and images, whose requests are made smaller.

**How much context does the agent carry?** Anthropic says the possible reduction in time to first token, meaning the wait before Claude starts responding, grows with the amount of context. An agent holding a very large conversation has more to gain than one holding a small conversation.

**Is the goal different pricing or different limits?** Message threads offers neither. Standard Claude token rates apply, and so do existing rate limits.